**`output-300k-2026-03-24`: supported models by family**

With the `output-300k-2026-03-24` beta header, these Claude models can produce up to 300k output tokens on the Message Batches API:

- Opus: Claude Opus 5.5, Claude Opus 5, Claude Opus 4.8, Claude Opus 4.7, Claude Opus 4.6
- Sonnet: Claude Sonnet 5.5, Claude Sonnet 5, Claude Sonnet 4.6
- Haiku: Claude Haiku 5.5

The higher limit applies to batch requests and not to the synchronous Messages API.